Pauses, filler words and bad takes are the parts of a recording that one Claude marketplace plugin says it can remove. The same plugin claims to locate the exact moment a person said something and to place B-roll (supplementary footage, either stock or archival) where it fits in the edit. These claims come from the listing for Cardboard, an AI video editor.